Oswin's monorepo holds about six thousand source files, and he wants one agent to inspect each. His script hands the whole list over in a single call and gets an error back.

He has met a limit of Claude Code dynamic workflows, the JavaScript scripts that orchestrate many subagents. In them, `pipeline()` runs one agent per list item and `parallel()` runs a set of agent tasks at the same time. One call to either takes up to 4,096 items. The runtime rejects anything longer with an error, since a silent cap would drop part of the work without the script knowing.

Splitting the list wouldn't be enough, because a second limit applies: a run allows 1,000 `agent()` calls, which guards against runaway loops. `agent()` spawns one subagent, so Oswin needs a plan in which the run stays within 1,000 such calls and no single list exceeds 4,096 items.